Credential deletion in the Claude Tag API, a beta for Claude Enterprise organizations only, cuts off the access that a Claude Tag Bundle credential gave Claude to an outside service. The access ends within about a minute. Nothing changes at the service itself, where the secret continues to work. If the secret has leaked, revoke it at the service in addition to deleting the credential from the Bundle.